After a config change, Tomás restarts the Claude apps gateway and it boots cleanly, yet the payments developers' traffic never appears in their AWS account. Looking again at `gateway.yaml`, he finds `groups: [payment-eng]` on their upstream, while the identity provider (IdP) calls the group `payments-eng`.

A `groups` list limits an upstream, which is an inference destination, to developers in those IdP groups. Each entry has to be written exactly as the IdP sends it in the groups claim. That is the same claim `match.groups` reads.

The clean boot proved nothing about the spelling, because the gateway doesn't compare entries with the IdP, and a misspelled group loads without any warning. Tomás checks the value the IdP actually sends, corrects the entry to `groups: [payments-eng]`, and restarts, since the gateway reads the file once at startup. The `groups` key requires Claude Code v2.1.314 or later on every gateway replica.